`anthropic.File(reader, fileName, contentType)` takes three arguments in the Anthropic Go SDK: the reader that holds the data, the file name to send, and the content type to send. The reader can be a file from `os.Open()` or a `strings.NewReader(...)`. The wrapped value goes in the `File` field of `anthropic.FileUploadParams`, and `client.Files.Upload()` returns file metadata that includes an `ID`.

```go
file, err := os.Open("/path/to/file.json")
if err != nil {
	panic(err)
}
defer file.Close()
fileMetadata, err := client.Files.Upload(context.TODO(), anthropic.FileUploadParams{
	File: anthropic.File(file, "custom-name.json", "application/json"),
})
if err != nil {
	panic(err)
}
fmt.Println(fileMetadata.ID)
```